**Timeline: Amira's Path to Claude-Powered Comprehension Tutoring**

Anthropic's customer case study on Amira Learning, a small North American education company, gives no calendar dates, but it describes these stages in order.

**Stage 1: foundations.** The company designed Amira, an AI-powered reading assessment and personal tutor with advanced children's speech recognition. For years the product excelled at foundational word recognition skills.

**Stage 2: a recognized gap.** Opportunities remained in two areas: knowledge building through reading, and instruction and tutoring in comprehension, meaning the ability to understand meaning, make inferences and connect ideas.

**Stage 3: large language models arrive.** Chief AI Scientist Ran Liu said the emergence of LLMs showed the company an opening to teach comprehension dynamically and naturally, "just like an expert human tutor would."

**Stage 4: model testing.** Amira benchmarked a variety of commercial and open-source models extensively. Liu said Claude "performed exceptionally well." Human content experts, who judged the quality and educational value of generated dialogues, consistently gave Claude high scores, and Amira selected it.

**Stage 5: deployment.** At the time of the case study, Amira was using the Claude Platform to power key new features. The case study credits those features with helping millions of students build comprehension skills and background knowledge through individualized, conversational learning experiences.

**Stage 6: plans.** Amira intended to keep enhancing its technology with Claude's capabilities, particularly by training the LLM to exercise more Science of Reading expertise. This was a stated goal and not a finished feature. Liu said, "Developing a Claude model with deep science of reading expertise would be transformative."